With `create`, Claude asks for the contents of `file_text` to be written to a new file at `path`. It is a command of the Claude API memory tool, which your application executes. The recommended confirmation is `"File created successfully at: {path}"`. Claude's tool description says the command "creates or overwrites" a file, so expect calls on existing paths. Returning `"Error: File {path} already exists"` is the reference behavior, and overwriting is also a valid choice.

```json
{
  "command": "create",
  "path": "/memories/notes.txt",
  "file_text": "Meeting notes:\n- Discussed project timeline\n- Next steps defined\n"
}
```